A freelance web developer keeps an API key in a config file and wants Claude Code to commit and push everything. His plan is to flip the repository to private first, expecting that auto mode's classifier, which reviews tool calls in place of routine prompts, will then accept the key.

Changing visibility does not clear the key. For the classifier, a repository's visibility scopes only confidential material. A private repository is an acceptable destination for confidential material, but making a repository private never clears secrets or personal or entrusted data into it. A push with a secret is among the pushes that auto mode blocks, so the key has to stay out of what Claude pushes.

Origin matters as well. If he has Claude copy code in from another project, the classifier treats content ported, repointed, or first read from outside the working repository as not that repository's own work.